The Agent Battle event server (anthropics/cwc-workshops) can run on any Docker host, which its README lists as hosting option C. The host sets `WORKSHOP_KEY`, the secret shared with participants' bots, and `ADMIN_KEY`, the facilitator key, and starts the service with Docker Compose:

```bash
WORKSHOP_KEY=devkey ADMIN_KEY=$(openssl rand -hex 16) docker compose up -d
```

The server is then fronted with anything that terminates HTTPS, such as Caddy, an ALB or a cloudflared named tunnel, and `PUBLIC_URL` is set to its public base URL.